**Seeing what your AWS KMS key policy actually says**

Several problems with Anthropic's customer-managed encryption keys (CMEK) on AWS KMS trace back to the key policy, such as a wrong organization ID or a missing workspace. Reading the current policy text lets you check for them. Fill in your region and key ARN, leave the policy name as `default`, and run this from the AWS CLI:

```bash
aws kms get-key-policy --region <REGION> --key-id <KEY_ARN> --policy-name default
```

The subcommand to remember is `get-key-policy`.